**Decision guide: did the unified Claude default reach a given Claude Enterprise organization or role?**

Anthropic turned unified Claude, its combination of chat and Claude Cowork, on by default for some existing Claude Enterprise organizations. An admin can work out whether the change applied by answering four questions in order.

1. **Does the organization have HIPAA, customer-managed encryption keys, or zero data retention for Claude Code?** If it has any one of these, it kept its current experience when the default changed.

2. **Had an admin already turned unified Claude on or off?** The default was aimed at organizations whose admins had done neither. Where a choice had been made in either direction, the organization was not in the group that Anthropic switched on by default.

3. **Is it an eligible existing Enterprise organization?** If so, and the first two answers are no, unified Claude was turned on by default.

4. **Does a custom role have unified Claude turned off?** Custom roles with that setting did not get unified Claude at the time the default changed.

An admin who finds that the default applied and does not want it has two scopes to pick from. Unified Claude can be turned off for the whole organization, or it can be turned off for a role. The organization-wide option fits a decision that covers all members, while the role option fits one that concerns a single role.